For turning what is said in a video into written text inside Claude, the Claude marketplace lists a plugin whose output is a clean, readable transcript marked with times and speakers. That result arrives either in the chat itself or as a file. The plugin that does this is called Video to Text, and its maker is Pagespool.